**Why distributed slash commands need extra care**

A Claude Code slash command that reaches people through a marketplace has to run in environments other than its author's, cover varied use cases and serve users whom the author does not know. For those reasons it calls for more thought than a command kept for personal use. Guidelines for this kind of command are collected in the marketplace-considerations reference, part of the command-development skill in the plugin-dev plugin of the anthropics/claude-plugins-official repository on GitHub.